**Q: Our merchandising and marketing people roll their eyes whenever AI comes up, and honestly I get it after the last few rollouts. What can we actually do about it?**

A: Anthropic's Enterprise AI Transformation Guide for Retail recommends addressing the skepticism directly. Begin by acknowledging past technology disappointments rather than ignoring them. Commit to measuring actual impact on customer experience and sales, not just technical metrics. Set up clear mechanisms for employees to give feedback and influence implementation. Commit to sunsetting, or retiring, AI applications that don't deliver on their value proposition. For merchandising and marketing teams in particular, the guide says to emphasize that AI enhances human creativity rather than replacing it. It also suggests demonstrating quick wins in 30-60 days.